`search_academy` is one of the 4 read-only tools that the Claude Academy connector gives Claude for working with Anthropic's free learning site, academy.claude.com. It searches across courses, lessons, tutorials, and use cases. The tool has two filters for narrowing a search: one for the kind of item and one for the product.